Whether the person running Anthropic's privacy plugin is a lawyer is captured as a choice among three roles. The user is either a lawyer or legal professional, a non-lawyer who has attorney access, or a non-lawyer who has none. For non-lawyers, the profile also asks for an attorney contact. Both fields sit under the "Who's using this" heading of the practice profile that the privacy-legal cold-start-interview skill, from the claude-for-legal repository, writes.